A game-localization agency buys Claude access through a writing-tools platform and is swapping one data-handling arrangement for another. The platform's developer has a checklist for downgrades whose second line says to clear the customer's eligibility setting.

For this customer, the second line must be skipped. The agency is going from Enterprise Frontier Safeguards (EFS) to zero data retention (ZDR) on Claude Platform, and a single eligibility mark on the user profile covers both programs. The platform keeps the mark and only moves the traffic.

The destination differs from an ordinary downgrade too. The agency's requests go through the workspace for ZDR traffic, unless the rules for stopping ZDR apply, and they keep carrying the agency's user profile ID. If the agency holds its own bucket, the platform asks before moving the traffic.